The compliance and QA (quality assurance) scenario in the `scribe` skill of the partner-built Zoom plugin for Claude recommends Zoom Scribe batch mode when transcripts must be generated offline for audits, QA scoring or archival search. It prefers two settings, each under a condition:

```
word_time_offsets=true
channel_separation=true
```

The first applies when reviewers need precise excerpts, and the second applies to stereo call recordings.